**Q: New to Claude Managed Agents on Amazon Bedrock. What exactly is a "memory store," and how does a session get to use one?**

Think of it as a labeled container that holds an agent's memories. In the beta API on Amazon Bedrock it appears as an object whose `type` is `memory_store`, and it carries a name such as "User Preferences".

To make a store available to a session, you attach it through that session's `resources[]` list. So the store is its own object with its own ID (in the form `memstore_...`), and `resources[]` is the link between it and a session. If you later want to change its name, description or metadata, you call `POST /anthropic/v1/memory_stores/{memory_store_id}`.